`download_cli.py` in claude-agent-sdk-python has three failure paths that the repository's verify skill drives using a stub `curl`. An HTML error page or an empty body, set as the stub's output, is refused by the body check with no retry. An emptied `PATH` shows that a missing `curl` fails fast in one attempt. Setting `CURL_EXIT=22`, the variable that controls the stub's exit code, shows that a genuine transient failure is still retried, across 3 attempts.